Amara's company runs a design-asset library, and each studio that subscribes has its own server address. Her roadmap has Claude moving files to and from a studio's library, and she intends to cover every studio with one entry in Claude's connector directory.

Covering them all with one entry means an Anthropic directory listing with a URL pattern, like `{tenant}.mcp.example.com`, where each user types in their own URL when they connect. The catch for Amara's roadmap is that Claude doesn't transfer files for a listing with a URL pattern. Handing studios their URLs as custom connectors, added by entering the address, wouldn't help either, because file transfers aren't available for custom connectors. They are offered, where available, only for a directory listing that meets the file-transfer requirements. A URL-pattern listing also needs the **Verified** label before it can be published.